"Best practices for using Claude Tag" is Claude Academy's guidance on working with Claude Tag across an organization. Claude Tag is added to Slack channels and takes on tasks that people hand it. The guidance has three topics: setting Claude Tag up where it has context, writing a task that goes well, and moving from one-off requests to work that Claude Tag runs on its own.